**Q: Is `claude_artifact_exported` a clean one-to-one log of every export? I want to count them.**

No. In the Compliance API feed at `GET /v1/compliance/activities`, one export can record more than one `claude_artifact_exported` activity, and some exports made by an artifact's code are not recorded at all. A raw count can run high or low.

The activity is written in these cases:

- A person exports a Claude Docs document from its page on claude.ai.
- A person saves a file from an artifact's page.
- A person sends a Claude Docs, Sheets or Slides file to Google Drive.
- Claude, or an artifact's code, exports a document through the Claude Docs connector.